Model-written shell commands reach the host unisolated when you run Claude's orchestration mode example, a single-file agent loop that splits substantive tasks across parallel subagents. The exposure grows during fan-out, because multiple agents are working at the same time. The component responsible is the example's bash tool, which has no sandbox around it. For local experiments, pick a folder and an environment whose contents the agents may safely touch. Any use past local experimentation needs sandboxing added first.